**Q: What extra do I get from design-handoff if I hook up our design tool and our ticketing system?**

Each connection adds two tasks in the `design-handoff` skill, which is part of the design plugin in Anthropic's anthropics/knowledge-work-plugins repository. If a design tool is connected, the skill tells Claude to pull exact measurements, tokens and component specs from Figma, and also to export assets and generate a complete spec sheet. If a project tracker is connected, it tells Claude to link the handoff to the implementation ticket and to create sub-tasks for each section of the spec. Both sets of steps depend on the matching connector being available.